Custom tools named `ant__` plus anything else are rejected by self-hosted Claude Managed Agents in releases after 0.17.0. An agent that has such a tool can't start sessions. For example, an agent with a custom tool called `ant__lookup` needs a new agent version in which the tool is renamed, say to `lookup`. Point coordinators and clients to that version. Until existing sessions end, clients have to handle the old name and the new one.